Processing each event only once takes some bookkeeping when a PHP client resumes a Claude Managed Agents session, since the listed history and the buffered live stream can overlap. The client remembers event IDs: all of those from the history up front, then each new one as it arrives live. A plain array named `$seenEventIds`, tested with `isset`, holds that record.

```php
// $seenEventIds[$event->id] = true was already set for each history event
foreach ($stream as $event) {
    if (isset($seenEventIds[$event->id])) {
        continue;
    }
    $seenEventIds[$event->id] = true;
    echo "{$event->type}: {$event->id}\n";
}
```